**Switching effort levels per task in C#**

An application may want one effort level for quick lookups and another for demanding analysis. The Claude API C# SDK gives it low, medium, high and max to pick from. All of them are enum members, so the choice can live in a variable and be placed in `OutputConfig` when the request is built. Their exact spellings are `Effort.Low`, `Effort.Medium`, `Effort.High` and `Effort.Max`.

```csharp
Effort level = isQuickLookup ? Effort.Low : Effort.Max;
var config = new OutputConfig { Effort = level };
```

`isQuickLookup` is the application's own `bool`.